**Q: How can I tell when our default Claude Code managed settings were last edited? Is it a Unix timestamp?**

Read `updated_at`, and no, it isn't a Unix timestamp. It is a date-time string in RFC 3339 format, such as `"2019-12-27T18:11:19.117Z"`. The field sits in the `BetaClaudeCodeRBACGroupDefaultManagedSettings` object that `GET /v1/organizations/claude_code/managed_settings/rbac_group_default` returns, and it gives the moment the default settings last changed.

When your organization has no default settings set, `updated_at` is `null`, so check for that before parsing the date. The endpoint belongs to the Claude Code Managed Settings API, which is in beta and open only to Claude Enterprise organizations.